Parallel tool use, the feature that lets Claude call multiple tools in a single response, is stable on these platforms:

- Claude API
- Amazon Bedrock
- Amazon Bedrock (bedrock-runtime)
- Claude Platform on AWS
- Claude Models on Google Cloud (Anthropic managed)
- Claude Models on Google Cloud (Google managed)
- Microsoft Foundry

Each of the seven entries carries the same stable status.